**Textbook passage: following one call from a Java service on GKE**

Consider a Java service on GKE that sends a Messages API request to Claude Models on Google Cloud (Anthropic managed). Three parties take part: the SDK client, Google Cloud's gateway and Anthropic.

The story begins at startup. In the Java SDK, `GoogleCloudBackend.fromEnv()` reads Application Default Credentials (ADC) and the connection variables: `ANTHROPIC_GOOGLE_CLOUD_PROJECT` (then `GOOGLE_CLOUD_PROJECT`), `ANTHROPIC_GOOGLE_CLOUD_WORKSPACE_ID`, `ANTHROPIC_GOOGLE_CLOUD_LOCATION` and `ANTHROPIC_GOOGLE_CLOUD_BASE_URL`.

ADC is Google's way of locating credentials, and any source it supports is acceptable. On GKE, as on Compute Engine and Cloud Run, the source is the service account attached to the workload, which the client uses automatically. An engineer running the service locally would use `gcloud auth application-default login`. A deployment with a service account key file would name its path in `GOOGLE_APPLICATION_CREDENTIALS`. Workload Identity Federation and service account impersonation need only their usual Google Cloud API configuration.

From ADC the client obtains a Google OAuth 2.0 access token scoped to `https://www.googleapis.com/auth/cloud-platform`, and each request carries such a token in its `Authorization: Bearer` header.

Access decisions then belong to Google Cloud. Its gateway at `claude.googleapis.com` performs three steps in order. It checks the Google Cloud credentials. It checks whether the caller, here the workload's service account, holds the IAM permission that the request requires, and Google Cloud returns HTTP 403 when it doesn't. Finally it forwards the request to Anthropic, where the request is validated.

A valid token therefore isn't sufficient. The service account also needs an IAM role granting the required permission before any request reaches Anthropic.